Anthropic's `k12-check-for-understanding` skill, when it makes its formative math check as slides, tells Claude to make the teacher guide a Claude Doc and to follow Claude Docs' own instructions. The guide uses the sections of the teacher template: each item word for word as on its slide, the item's answer and interpretation table, and what to look for. If Claude Docs functionality is not available, Claude is to write the guide as the teacher `.html` file instead.